**Still prototyping, and my session is stuck on an approval. Quick way to unblock it from a shell?** I haven't built any UI for Claude Managed Agents yet and would rather not paste event IDs into JSON.

Use the CLI:

```
ant beta:sessions connect
```

It connects your terminal to a Managed Agents session, shows the tool call that is waiting, and lets you allow or deny it interactively. When you choose, the command sends the `user.tool_confirmation` event for you, which is the same event that application code would send.

The calls that wait this way are those that evaluated to `ask`, either under the `always_ask` permission policy or under `auto` when the server reached no determination. Calls that the server denied under `auto` can't be overridden. Managed Agents is in beta.